**`ForkSessionResult` (Python Agent SDK)**

`ForkSessionResult` is what `fork_session()` returns in the Python Agent SDK, and its `session_id` holds the UUID of the newly created session. Passing that value as `resume` in `ClaudeAgentOptions` continues the fork. One limit applies: the original session's file checkpoints are not included, so the fork cannot be rewound to a checkpoint captured before it was made.

```python
from claude_agent_sdk import ClaudeAgentOptions, fork_session, list_sessions

sessions = list_sessions(directory="/path/to/project", limit=1)
if sessions:
    forked = fork_session(sessions[0].session_id, title="Try the OAuth approach")
    options = ClaudeAgentOptions(resume=forked.session_id)
```